Sending multiple documents to Claude in one prompt calls for a clear separation between the documents, and between each one's text and its metadata. For current Claude models (Claude Haiku 4.5 and Claude 4.6 and later models included), nested XML does this. One entry looks like the following, with `{{ANNUAL_REPORT}}` standing in for the report's text:

```xml
<documents>
  <document index="1">
    <source>annual_report_2023.pdf</source>
    <document_content>{{ANNUAL_REPORT}}</document_content>
  </document>
</documents>
```

Additional entries go in the same outer element, and the question comes after it closes. The wrapper for each entry is `<document>`, with `<source>` and `<document_content>` as its subtags.